Three items on the quality checklist of the vendor-agreement-review skill, in Anthropic's claude-for-legal commercial-legal plugin, govern how issues are written up before delivery. Every issue must come with specific replacement language. Risk levels must be calibrated, meaning that not everything is rated Critical, the top severity level. The approver must be named, and a generic instruction such as "escalate to legal" does not satisfy the check.